**Graceful degradation pattern (Zoom plugin for Claude)**

Graceful degradation is one of the patterns in the authorization-patterns reference of the partner-built Zoom plugin for Claude, kept in the anthropics/knowledge-work-plugins repository. It handles partial permissions in a chain of Zoom API calls, meaning the case where an access token holds the scopes for some steps of the chain but not for all of them. Like everything else in that reference, the pattern is an example of how developers can structure authorization logic in their own backend. It is not one of Zoom's internal authorization mechanisms.